**Q: Can't resolve `EventSendParams` or `BetaManagedAgentsUserMessageEventParams` in my Java project. I tried importing them from `com.anthropic.models.beta.sessions`. Wrong package?**

Yes, they sit one level deeper. Both classes, which the Anthropic Java SDK uses for sending a user message to a Claude Managed Agents session (a beta API), belong to `com.anthropic.models.beta.sessions.events`:

```java
import com.anthropic.models.beta.sessions.events.BetaManagedAgentsUserMessageEventParams;
import com.anthropic.models.beta.sessions.events.EventSendParams;
```

The package you tried holds session classes such as `SessionCreateParams`. A user message is sent as an event, so its classes live in the `events` subpackage. `BetaManagedAgentsUserMessageEventParams` describes the message itself, while `EventSendParams` is the request object that you pass, along with the session ID, to `client.beta().sessions().events().send(...)`.